**Access bundle for a Claude Tag AWS role**

The **Access bundle** list in Claude Tag's Connect an AWS role dialog picks the bundle that will hold the connection, and the bundle decides where the role applies. Select an existing one, or click **New bundle** if the dialog shows it, fill in **Bundle name**, and click **Create bundle**. **Connect role** finishes the step. Each role can be connected in a single bundle. Claude uses it in that bundle's channels, subject to the limits for channels with guests and Slack Connect channels. A bundle made in this dialog applies nowhere until you choose places.